To answer a Stripe dispute, a user might want to view the dispute, pull supporting evidence from records they already hold, and check the response before it goes out. One plugin in the Claude marketplace claims in its listing to cover those three steps. According to that listing, the response leaves from the plugin's own website, and it is sent in one of two ways: the user taps to send it, or Autopilot sends it. That plugin, built around meeting the deadline for Stripe chargebacks and disputes, is ChargebackDesk.